For the off-season, an ice-cream truck franchise put its hourly route-suggestion agent on hold. The backup it is now restoring was taken on 0.20.0 of self-hosted Claude Managed Agents, while that timer was still active, and the developer assumes the hold will survive.

It won't. Scheduled deployments, the agent work that runs on a schedule, follow the schedules in the backup, even if someone archived, paused or edited them later. With a backup from 0.20.0 or later, that work can restart as soon as a server does. Pause them all in the restored database before starting a server:

```sql
UPDATE deployments SET paused = TRUE, next_run_at = NULL
  WHERE archived_at IS NULL AND NOT paused RETURNING id;
```

Save the output, which lists the IDs that the statement paused. Backups from earlier releases skip this step.